A sales enablement specialist wants recorded Zoom demos copied into the team library without anyone clicking a button. The contractor writing the script has to decide what starts each download and how the request should behave.

For downloading recordings through the Zoom REST API, the rest-api skill of the Zoom plugin, which is partner-built and lives in Anthropic's knowledge-work-plugins repository, gives two pieces of advice. The first is to use webhooks, Zoom's event notifications, to trigger downloads. This fits the skill's wider recommendation of event-driven architecture over polling. The second is to follow redirects and keep the auth headers.

The second point addresses a frequent difficulty: the skill lists `download_url` authentication and redirects among the common forum questions about recordings. The contractor therefore starts each download from a webhook and makes sure that the script follows redirects while keeping its auth headers.